A freelance automation consultant already writes good prompts, but a client now wants Claude to work with tools as part of an existing workflow, and the consultant has never set that up. The relevant lessons are in "Tool use," the fifth and last course in anthropics/courses, the GitHub repository of Anthropic's educational courses. In the README's words, it "teaches everything you need to know to implement tool use successfully in your workflows with Claude." The consultant can reach it through the fifth entry in the README's list. Anthropic suggests taking it after the other four courses: Anthropic API fundamentals, the Prompt engineering interactive tutorial, Real world prompting, and Prompt evaluations. If any of those topics is unfamiliar, the suggested route is to complete them first.